# Worked example: rolling Claude Tag out to engineering channels

An organization Owner wants Claude in every Slack channel whose name starts with "eng-", equipped with the team's repositories, and absent from the social channels. All of the work happens on the Claude Tag admin page at `claude.ai/admin-settings/claude-tag`.

1. **Check pairing and restrictions.** This group of settings covers paired Slack workspaces, DM permission, guest-channel behavior, searchable channels, who may invoke Claude, whether Claude is on in each scope, and the **Claude Tag version** each scope uses. The Owner confirms that the engineering workspace is paired and that Claude is on there. Some Team plan organizations would see a single on-or-off switch here rather than per-scope settings.
2. **Prepare a bundle.** A bundle is the collection of connectors, domains, repositories, plugins, and instructions Claude uses wherever the bundle applies. The team needs one more connector, so the Owner goes to the **Claude's connectors** tab; a new plugin or skill would go through **Skills and plugins**.
3. **Write channel name rules.** These are patterns matched against channel names, and they can do three things. The Owner uses one pattern to attach the bundle to every engineering channel, has Claude join new public engineering channels automatically, and uses another pattern to keep Claude out of the social channels.
4. **Adjust individual scopes.** A scope is a channel, a workspace, or the entire organization, and most admin settings apply at that level. For channel-specific changes, the Owner opens that channel's page on the **Channels** tab under **Claude's access**.